**Pausing one thread or all threads in an Amazon Bedrock session**

Stopping the agent and handing control back to the user, in a Managed Agents session on Amazon Bedrock (beta), is the job of the `user.interrupt` event. Pausing a single thread requires that thread's ID in `session_thread_id`. An interrupt lacking that field is broader in a multiagent session, where all threads that are not archived get interrupted. In a single-agent session, the same unscoped interrupt affects just the primary thread.